Additional internal limits in Claude structured outputs apply to how large the compiled schemas become, as opposed to how many strict tools a request has. They work alongside the explicit limit of 256 tools with `strict: true` per request (some limits differ on Claude 5.5 and earlier models). Meeting the explicit limit does not ensure a request meets the internal ones. Optional parameters, union types, nested objects, and the tool count interact, and together they can produce a compiled result that is disproportionately large.